**Q: Can someone at my company get hold of my Claude chats? We're on Enterprise.**

Yes, one role can. On a Claude for Work plan, meaning Team or Enterprise, your organization designates a Primary Owner who manages member accounts and their data. The Primary Owner is able to request access to your user data through data exports. An export may contain your conversations with Claude, the files you uploaded, and your usage patterns, so it can reach beyond chat text. If you want to know more about data privacy in your particular account, Anthropic encourages you to contact your organization's account owner or owners.